Ratings, amenities and photos give a traveler ways to weigh one hotel against another, and a direct booking link leads from that comparison to a reservation. A hotel search integration in the Claude marketplace states on its listing that its results contain all four of these items, so that users can compare options and then book on the site the integration is named after, Super.com.